**Four mistaken assumptions about Enterprise Frontier Safeguards on Amazon Bedrock**

Engineers who learned Enterprise Frontier Safeguards (EFS) on Claude Platform tend to carry over habits that don't fit Amazon Bedrock. EFS keeps retained prompts and responses in storage that the customer controls. The corrections below are for platforms, meaning companies that serve Claude to their own customers ("end customers") through Bedrock.

*"The linked EFS pages can be followed word for word."* The EFS pages that the Bedrock platform guide links to describe Claude Platform. Four topics need translating as you read: workspaces, storage setup, getting Safety Cases, and alerts for new Safety Cases.

*"An end customer's traffic goes to an EFS workspace."* On Bedrock, the counterpart of a workspace with EFS on is the end customer's own Bedrock project in your AWS account. The counterpart of a workspace without EFS is a request sent without a project. The difference matters in code, because a request that names no project can be served without EFS and with no error.

*"Storage is configured the way it is on Claude Platform."* A Bedrock platform sets up storage through AWS instead. The bucket and key are saved on each project, not on the account, with `aws bedrock put-project-data-retention-storage`.

*"There are several ways to get Safety Cases."* A Safety Case arises when automated review finds possible misuse. On Bedrock it comes only as a file, which appears in the bucket under `review-cases/` and lists the flagged transcripts. Where a Claude Platform page describes alerts for new Cases, use S3 event notifications. Whoever holds the bucket has 7 calendar days from the Case's arrival to save a response as `review-responses/CASE_ID.json`.